**What do we gain and risk by adding CMEK to our EFS setup?**

*My team is split on it. We resell Claude from Google Cloud and want the tradeoff spelled out.*

A customer-managed encryption key (CMEK) is optional in Enterprise Frontier Safeguards (EFS, in beta). You gain a cutoff: disabling the key blocks access to the records, the encrypted copies of prompts and responses in your bucket.

Two limits come with it. Disabling the key also stops your end customers' requests. And the key covers only those records: Safety Cases and the readable text copies of flagged prompts and responses rely on the Cloud Storage bucket's own encryption.